A ferry company is building an agent that updates sailing times in a desktop scheduling program. The developer drafts a paragraph telling the model that it works inside a sandbox, then wonders whether her route-naming rules will survive alongside the API's own wording.

With the Claude API's computer use tool (`computer_toolset_20260801`, supported on Claude Opus 5.5), including the tool makes the API generate a system prompt specific to computer use. It resembles the regular tool use system prompt but opens differently:

> You have access to a set of functions you can use to answer the user's question. This includes access to a sandboxed computing environment. You do NOT currently have the ability to inspect files or interact with external resources, except by invoking the below functions.

Her rules go in the `system` parameter. As in regular tool use, that text is respected and becomes part of the combined system prompt.